**Where page images, styles, scripts, and data may come from**

On devices running Claude Desktop on third-party (3P) before version 20.3155.0, the `block` site policy lets a page in the built-in browser fetch images, styles, scripts, and data only from allowed sites. The hosts serving them have to be in `builtinBrowserAllowedDomains` as long as those devices haven't updated. From 20.3155.0 the rule is looser, and it works in both directions: a page can load those resources from a site, and its scripts can send data to that site, unless the site is listed in `builtinBrowserBlockedDomains`.